**My notes say Claude Platform on AWS mirrors the Claude API model for model on interleaved thinking. Still right?**

Update the notes, since the Mythos family is missing. Claude Platform on AWS lists no Mythos model for interleaved thinking, which is reasoning between tool calls. The other families do match the Claude API, in the Messages API and in Managed Agents: Claude Fable 5, 5.1 and 5.2; Opus 4.6, 4.7, 4.8, 5, 5.5 and 5.6; Sonnet 4.6, 5, 5.5 and 5.6; and Haiku 5.5. Claude Opus 4.5 and Claude Haiku 4.5 appear there only as a Messages API beta, which needs the deprecated extended thinking, and they aren't listed under Managed Agents.